**Can a connector's app inside Claude use my phone's camera or mic? I figured it works the same on iPhone and Android once I grant permission.**

The two platforms differ. In Claude for iOS, an interactive connector's app, which is the service's interface displayed within a conversation, can use the camera and microphone only after you allow it. In Claude for Android, such an app can't use the camera or microphone at all.

The app comes from the connector's developer, so on iOS base your decision to allow camera or microphone use on how far you trust that developer. The connector's Verified, Community, or Custom label shows how closely Anthropic has reviewed it.